Code execution, web search, web fetch and the advisor tool are Claude's server-side tools that Amazon Bedrock's `bedrock-runtime` endpoint does not support. An application calling Claude through the `InvokeModel` or `Converse` API therefore cannot count on any of the four. The same holds for three pieces of agent infrastructure: Agent Skills, the MCP connector and programmatic tool calling. Tool use itself remains supported on the endpoint.